**Messages in a session with async tools**

In Claude Managed Agents (beta), a message is one of the things that ends the agent's wait in a session with async tools. It has two possible origins: you, the developer, or the session itself. A message from inside the session is one of three things: a subagent's reply, a follow-up from the primary thread, or the notice that a workflow run ended.